The `oncall-setup` skill in Anthropic's oncall-kit, a markdown instruction file for Claude, lists its own triggers. It is meant for a user who wants to "set up on-call", "bootstrap the on-call kit" or "onboard this channel", or who has just installed the oncall-kit plugin. The skill is divided into five gated phases, each ending at a stop for human input. It gives Claude two limits: never run more than one phase per turn, and never activate anything before Phase 4 sign-off.